Bringing SonarQube's code quality and security analysis into Claude Code is the purpose of one plugin in the Claude marketplace. A developer who works in Claude Code and wants that analysis integrated there can look for the listing named SonarQube Agent Plugins, which appears among the marketplace's plugins at https://claude.com/marketplace/plugins/sonarqube-agent-plugins.